`scripts/init-artifact.sh` is the initialization script of the web-artifacts-builder skill in Anthropic's anthropics/skills repository. It creates a new React project for a claude.ai artifact and takes the project's name as its argument. After it runs, the next command changes into the directory of that name, where `<project-name>` stands for the chosen name:

```bash
bash scripts/init-artifact.sh <project-name>
cd <project-name>
```